`/effort` is a slash command, added in Claude Code 2.1.76, that sets the model effort level. The same version introduced the `PostCompact` hook, which fires after compaction completes, and a CLI flag, `-n` / `--name <name>`, that sets a display name for the session at startup.

```bash
claude --name <name>
```